**`claude self-hosted-runner decode-token`**

`claude self-hosted-runner decode-token` can show whether a Claude Code self-hosted runner registers through the self-hosted Agent Proxy, which is in public beta. Run it in a session with no repository:

```bash
claude self-hosted-runner decode-token
```

The check passes when the command answers `this is a proxy session token` instead of printing claims. It applies to any runner except one that registers directly.